**Two tile paths on the Access Transparency log. Difference?**

They hold different data. In the beta transparency log on Anthropic's Compliance API, `GET /tile/{level}/{index}` serves a Merkle hash tile, while `GET /tile/entries/{index}` serves an entry bundle of leaf bytes. A leaf is the deterministic serialization of one event's documented fields.

You'll use two more routes alongside them. `GET /checkpoint` gives you the most recent signed checkpoint, a short text that states the log's origin, size and root hash. `GET /keys` gives you the verifier key set, the public keys that sign checkpoints. All of these paths sit under `https://api.anthropic.com/v1/compliance/transparency_log/`.

Tiles, entry bundles and checkpoints follow the wire format of C2SP tlog-tiles, an open specification for serving such logs, exactly.